**Q: Valid `category` values for Post-hoc Analyzer suggestions in skill-creator?**

There are six. The Post-hoc Analyzer, which suggests improvements for the skill that lost a blind comparison, uses `instructions` for changes to the skill's prose instructions and `tools` for scripts, templates or utilities to add or modify. It uses `examples` for example inputs/outputs to include, `error_handling` for guidance on handling failures, `structure` for reorganization of skill content, and `references` for external docs or resources to add. A suggestion in the analyzer's JSON output looks like this:

```json
{
  "priority": "high",
  "category": "tools",
  "suggestion": "Add validate_output.py script similar to winner skill's validation approach",
  "expected_impact": "Would catch formatting errors before final output"
}
```